**Did the switch to Amazon Bedrock work?**

A real estate listings company has changed its self-hosted Claude Managed Agents server to send model calls to Amazon Bedrock rather than the Claude API. The developer edited `inference.provider`, supplied the AWS credential, and restarted the servers. Now they want a sign that the change took hold before agents start writing listings.

The first check is the server log, which should contain this line:

```text
level=INFO msg="upstream credential resolved" provider=bedrock
```

It confirms one thing: the server found a credential for the provider. It gives no proof that the AWS account has a given model enabled. If a model is missing, the problem surfaces later as a `session.error` on the first turn that uses it.

A fuller check therefore has two parts. Find the log line, then run a turn with each model that the agents name and watch for `session.error`.